Prompt caching and cache duration are the first two Claude API cost levers to try, in that order. Caching repeated context has no quality cost and is faster. In Anthropic's tests it cut cost by a factor of 4.8 to 7.2 on a research agent and by 83% to 86% on a small triage agent. The duration choice is between the 5-minute default and a 1-hour cache. With 1 turn in 10 arriving after a pause, the default cost 54% more; with 1 in 20, the two cost about the same.